Stage, funding round, role and location are the four ways of narrowing down a pipeline that appear in one Claude marketplace listing for a customer relationship management (CRM) product. That listing belongs to Attio. It states that users of the Attio integration can search their pipeline and filter it by any of those criteria while working in Claude.